**Q: I build a weekly spend summary with the Anthropic PHP SDK and want to narrow it to Claude Meetings or Claude Science. Can the reports do that?**

Both are available in the product filter of the usage and cost reports, though they arrived in different releases. Version 1.21.0 of the Anthropic PHP SDK (2026-12-14) added Claude Meetings to the product filter, and version 1.23.0 (2026-12-18) added Claude Science. To have both, use 1.23.0 or later.

Version 1.21.0 also added chat and session tags to the usage and cost reports, which may be useful for the same summary.